The description of the amendment-history skill, in the commercial-legal plugin of Anthropic's claude-for-legal repository, lists the requests it is meant for. They include "what changed in this contract over time", "show me the amendment history", "where's the latest [clause]" and "how has [provision] evolved", where the brackets stand for the clause or provision the user names. The skill is also intended for cases where a user uploads multiple versions of an agreement.